**Q: Found `claude-opus-5` configured as advisor under a Claude Opus 5.6 agent. Misconfiguration?**

That pair is valid. For the advisor tool (beta, Messages API), where an executor model runs the task and consults an advisor model, five advisors have the same reach: `claude-opus-5-6`, `claude-opus-5-5`, `claude-opus-5`, `claude-mythos-5` and `claude-fable-5`. Each can advise every executor in the compatibility lists apart from four: Claude Fable 5.1, Claude Mythos 5.1, Claude Fable 5.2 and Claude Mythos 5.2. With those four, the API returns a `400 invalid_request_error`.

Claude Opus 5.6 has one extra condition. It is a Covered Model, which requires 30-day data retention unless your organization qualifies for zero data retention, and this also applies when it is the advisor. Claude Opus 5.5 isn't a Covered Model and advises the same executors.